Standard and Premium seats on a Claude Team plan each add to the plan's monthly Claude API credit, at $20 USD and $100 USD per seat respectively. The contributions are combined into one balance, and that balance is capped at $500 USD a month. Discounted Team plans (Nonprofit and Scientists) are eligible too, and their seats earn the same amounts.